**Reviewer's checklist: spotting a faulty daily production report**

A page produced by the daily-production-report skill, part of the Claude for Manufacturing plugin, can be tested against the skill's own rules. Each item below describes a fault and the rule it breaks.

- **OEE appears as one number.** OEE (overall equipment effectiveness) is computed per asset or line, and its three components, availability, performance and quality, must always be shown separately.
- **A missing component shows as 1.0.** The skill never allows that substitution.
- **No line sits under the OEE table.** The quality convention is stated on every run. The basic form is quality = good ÷ (good + scrap).
- **The rework caveat does not match the export.** The words "no rework column, so first-pass yield could not be applied" belong only on a report whose export lacks that column. With rework data present, quality is first-pass yield, good ÷ (good + scrap + rework), the line says so, and the caveat is not printed.
- **`Other` heads the list of downtime causes.** That reason code never appears in a cause ranking. Events and minutes coded `Other` or left blank are counted first and stated as a separate finding. Only named codes are then ranked, with a caveat that the picture is incomplete by that share. The skill says a priced table with `Other` in row 1 tells the meeting that the plant's biggest problem is a word, and calls it the single most common way the report has been wrong.
- **A scrap count does not fit its dollar figure.** Every quantity in the priced-losses table has to be printed from the computed figures block, not recalled from memory. The skill's illustration is a table that says 155 units against a figure computed from 62, which "has been typed, not printed."